**How to Prepare a Claude Cowork Launch**

These steps are for a rollout team, meaning the people who set up Claude Cowork for an organization and introduce it to staff.

**Work through the setup checklist.** Open the Cowork setup checklist on Claude Academy and use it to put the fundamentals in place so that your team can begin working in Cowork. Your progress saves in the browser you are using, so return to that same browser when you resume.

**Read the deployment article for each operating system.** The Help Center treats the two separately: one article is "Deploy Claude for Mac" and the other is "Deploy Claude for Windows." If your staff use both kinds of computer, read both.

**Review the governance controls.** Four Help Center articles apply here, one for each control:

- "Restrict access with IP allowlisting"
- "Enforce tenant restrictions"
- "Manage group spend limits"
- "Set organization instructions"

**Attach the course catalog to your launch announcement.** Anthropic courses are self-paced, which means that each person can take them on their own time. Claude Academy advises sending the catalog together with the Cowork launch announcement, so that everyone who hears about the launch also has a place to keep learning. Draft the announcement with the catalog already included, and it will go out to the whole team on launch day.